During a hectic reorganization, Felipe edited the same engineer in the company directory three times in a few minutes, moving her between teams, and then forced a refresh in Claude. One of the edits doesn't seem to have landed.

His company uses SCIM provisioning on the Claude Enterprise plan, which syncs members and groups from the identity provider and processes automatic updates in a queue. If an admin triggers a manual sync while background changes are still processing, the organization takes the most recent change for each member or group. When multiple changes are queued for the same member or group, as with Felipe's engineer, another resync may be needed to make sure that everything applies correctly. Felipe can run it with "Check for updates" at Organization settings > Groups, or with "Sync" at Organization settings > Organization and access under User provisioning.